**Declared breaks under the Anthropic Terraform provider's REVIEW.md**

REVIEW.md of the Anthropic Terraform provider gives no discount to a break that the author announces. A `!` in the pull request title or a `BREAKING CHANGE:` note leaves the severity where it was, because a declared break costs Terraform users just as much as an undeclared one. The reviewer files the same blocking finding and spells out the compatible alternative. Maintainers may still decide to ship the break, and the file says review "makes sure it is never the easy path."